**Q: Are an organization's external keys handled by the same methods as its API keys? I'm using Anthropic's TypeScript SDK.**

No, external keys have their own beta resource, `client.beta.organization.externalKeys`, separate from `client.beta.organization.apiKeys`. These three methods return a `BetaExternalKey`:

- `create({ ...params })` sends POST /v1/organizations/external_keys.
- `retrieve(externalKeyID)` sends GET /v1/organizations/external_keys/{external_key_id} and takes just the ID.
- `update(externalKeyID, { ...params })` sends POST /v1/organizations/external_keys/{external_key_id}.

To enumerate them, call `list({ ...params })`, which sends GET /v1/organizations/external_keys and returns a `BetaExternalKeysPageCursor`.

```ts
const key = await client.beta.organization.externalKeys.create({ ...params });
const page = await client.beta.organization.externalKeys.list({ ...params });
```